**`xlsx`, `docx`, `pptx` and `pdf`**

These four names identify pre-built skills that Anthropic supplies for Claude Managed Agents (beta). They cover common document tasks on Excel, Word, PowerPoint and PDF files. A skill is a reusable, filesystem-based resource that gives an agent domain expertise and loads on demand. Pre-built skills are referenced by name: the name goes in `skill_id`, and `type` is set to `"anthropic"`. An entry for the agent's `skills` array in the Python SDK:

```python
{"type": "anthropic", "skill_id": "xlsx"}
```